**One request or several for a model, prompt and advisor change?**

*I've drafted a new system prompt, chosen a new advisor and picked a new model for my Claude Managed Agents agent. Should I roll those out step by step?*

Put them in a single update. In Claude Managed Agents (beta), you send `model` as an object that holds the new model's ID and every setting you chose, such as `effort`, `speed` or `inference_geo`:

```python
model={
    "id": "claude-opus-5-6",
    "effort": "medium",
}
```

An update to a new model replaces the whole `model` value, so any setting you leave out is reset. The Python fragment above, for instance, carries no inference geo pin. Include the prompt changes and the advisor change in the same request. The advisor, a second model that the agent consults, must pair validly with the new model after the update, or the API returns a 400 error.